**Q: Order of operations? Session first and attach an agent afterwards, or the reverse?**

The agent comes first. A Claude Managed Agents session needs an agent that already exists, so `agents.create()` has to run before any session is started. In the Python SDK that means calling `client.beta.agents.create(...)` once, then referring to the result in `client.beta.sessions.create(...)`.

The session's `agent` parameter accepts either of two shapes. One is the bare ID:

```python
agent=agent.id
```

The other is an object that carries the ID along with the version:

```python
agent={"type": "agent", "id": agent.id, "version": agent.version}
```

Since agents are persistent, later sessions reuse the same stored ID and don't need a new agent.